**Plugin or Managed Agent: Two Ways to Run Claude for Legal**

The README for Claude for Legal (GitHub repository anthropics/claude-for-legal), a collection of legal agents, skills and data connectors, says that everything in it is available "two ways from one source." The table compares the routes.

| | Plugin route | Managed Agents route |
|---|---|---|
| Method | Install as a plugin | Deploy through the Claude Managed Agents API |
| Where it runs | Claude Cowork or Claude Code | Behind your own workflow engine |
| System prompt | Same | Same |
| Skills | Same | Same |

Because the prompt and skills do not change, the user's choice concerns location.

For someone starting in Cowork, two things come first: an installation of Claude Desktop and access to Claude Cowork. New users are pointed to QUICKSTART.md, which the README describes as a 60-second install, while the README remains the complete reference.

On the managed side, the repository includes managed-agent cookbooks for workflows that run on a schedule and keep watch on a feed. The five it names are the renewal watcher, the docket watcher, the regulatory feed monitor, the diligence grid and the launch radar.

The README also describes guardrails built into the plugins, reflecting that their output is a draft for attorney review. Citations all carry source attribution, and jurisdiction assumptions are brought to the surface. Privilege questions and subjective legal calls get conservative defaults. Before anything is filed, sent or relied on, there is an explicit gate.